A pest-control advice chat sometimes gets a declined answer from Claude, marked `stop_reason: "refusal"`. The developer has pasted the same check after each call: look at the stop reason, switch models, send again.

The Anthropic SDK ships a refusal-fallback middleware that does this job. Middleware is code that runs around each request and response. When Claude declines a request sent through `client.beta.messages`, this built-in one automatically sends the request again to a fallback model, meaning a second model that gets the declined request.

Two limits matter. It is off until you register it, so a client without it never resends this way. On a streaming request, it can also hand the refusal back to your code without a second send, even when a fallback model remains. The chat's streaming path should keep its handling for `stop_reason: "refusal"`.